Cache read pricing on Claude Platform depends on which model serves the request. A cache read, meaning input tokens read from the prompt cache, costs 10% of the base input price unless the model has a reduced rate. The rate is 5% on Claude Opus 5.6, Claude Opus 5.5, Claude Sonnet 5.6 and Claude Sonnet 5.5. It drops to 2.5% on Claude Fable 5.2, Claude Mythos 5.2, Claude Fable 5.1 and Claude Mythos 5.1.